**Migration note: bringing a sliding-window chatbot to Claude Opus 5.6**

Many chatbots keep costs down by deleting the oldest turns, or by swapping them for a summary the application writes itself. Moving that design to Claude Opus 5.6, or any other model with preserved thinking, needs one extra step.

**What changes.** A thinking block depends on the messages that preceded it. The Claude API enforces this with a prefix check, and a failing request can get a 400 error. When the window slides and turns 1 through 10 disappear, the thinking in turn 11 onward followed messages that no longer exist, so it fails the check. A homemade summary has the same effect as a plain cut.

**The extra step.** For each turn you keep, choose one approach:

1. Delete the thinking from the kept turn in your own code, then send the request.
2. Send `"drop_block"`.

**What you keep.** Claude goes on reading the retained turn under either approach; only its thinking is absent.

**Check the route before picking approach 2.** If your traffic passes through a gateway that admits only fields it recognizes, `"drop_block"` may not be available to you. The gateway's allowlist has to include `thinking.block_binding`, and it has to accept the `thinking-binding-controls-2026-08-01` beta in the `anthropic-beta` header. Ask the gateway's operators to add both. Until they do, approach 1 handles the kept turns inside your application.